**Q: Finance wants to know where the charges land. If our developers use Claude Code and Claude Desktop against our Google Cloud project, does Anthropic send a separate bill for that?**

On Claude Models on Google Cloud (Google managed), the bill comes from Google Cloud. The usage is charged as Agent Platform usage; Agent Platform, formerly Vertex AI, is the part of Google Cloud where Google operates the Claude models. Messages your developers send from Claude Code or from Claude Desktop are included in that same usage. The project has to have billing turned on before setup begins.